The database behind a fitness-coaching chatbot has a true/false column recording whether each prompt differed from the previous one. Some rows don't fit either answer, and the developer needs to know what states to store.

With cache diagnostics on the Claude API, which compares a request to the one named in `diagnostics.previous_message_id` to explain prompt cache misses, the `diagnostics` field on the response `Message` takes three possible values, so two states are too few. It can be `null`. It can be `{"cache_miss_reason": null}`, an object with an empty reason, meaning the comparison had not finished. Or it can be `{"cache_miss_reason": {...}}` with a reason attached. In the Python SDK, three branches cover them:

```python
diagnostics = response.diagnostics
if diagnostics is None:
    state = "null"
elif diagnostics.cache_miss_reason is None:
    state = "pending"
else:
    state = diagnostics.cache_miss_reason.type
```